Handing the summarizing call to a different model can cost the reasoning in recent turns. Suppose two summarizing requests have run since a turn's thinking was produced, and one of them used a model that lacks preserved thinking. That turn's thinking no longer verifies, even though the other request was fine. Claude API on-demand compaction (beta `compact-2026-09-04`) requires every compaction request in that span to run on a model with preserved thinking.